Effort on Claude Fable 5.2 starts at `high` on the Messages API: that level is the model's default. Effort is one of the levers on the Claude Platform that trade cost for intelligence. Anthropic's measurement of prompt cache durations on Claude Fable 5.2, a triage job comparing the 5-minute cache, the 1-hour cache and keep-alive requests, ran at this default level.